Dropping two words is the rule for remembering how C# code identifies Claude API stream events: neither `Message` nor `Raw` appears after `TryPick`. The message-level checks therefore have short names, `TryPickStart`, `TryPickDelta` and `TryPickStop`. The content block checks keep their descriptive part: `TryPickContentBlockStart`, `TryPickContentBlockDelta` and `TryPickContentBlockStop`. A name that puts the prefix back, such as `TryPickMessageStop`, is not in the SDK. All six real methods are called on a `RawMessageStreamEvent`, the type of each item from `client.Messages.CreateStreaming`.